An administrator who looks in `%localappdata%\Microsoft\Office\16.0\Telemetry` for add-in events from a Claude for M365 session on Windows will find them recorded only if logging was already switched on. Microsoft Learn states the reason: "By default, data collection is disabled in Office." The Office Telemetry Log, which that folder holds, starts capturing events once the policy named `EnableLogging` has been turned on.